Amara, a backend developer, writes a detailed instruction at the end of a packed Claude Code session and wonders what will survive when the conversation gets shrunk to fit.

When automatic compaction runs on a `Prompt is too long` error, it normally summarizes the oldest exchanges and keeps the newest. There is also a last resort. If Claude Code can't summarize any whole exchange, it keeps her newest prompt word for word and summarizes everything before it. In that case, if the conversation doesn't end with her prompt, it summarizes the whole conversation instead. This recovery is skipped when the content to carry forward holds no model reply and less than about 1,000 tokens of her own text; then she runs `/clear`.

Before v2.1.269, compaction failed whenever it couldn't summarize a whole exchange, so such a session hit the error again on every turn.